**Turf: Infrastructure-as-Code Inside Claude Code**

Turf is a plugin listed in the Claude marketplace at claude.com/marketplace/plugins/turf. Its listing describes it as a "self-hosted, autonomous infrastructure-as-code tool, built on OpenTofu." Infrastructure-as-code means that infrastructure is described in configuration files and a tool acts on those files. With Turf installed, a user can plan, apply and destroy Terraform-compatible configurations without leaving Claude Code.

Those three verbs cover the life of a configuration. A plan sets out the changes to be made, an apply carries the plan out, and a destroy removes the infrastructure that the configuration manages.

Turf's default approval rule shows how far the autonomy reaches. Claude applies a low-risk plan itself. For any other plan, and for a destroy, Claude asks the user first. This division is only the default, and the user's AGENTS.md or CLAUDE.md file can change it.

The self-hosted side is visible in the way the tool is set up. The Turf component included in the plugin runs on the user's own computer. According to the listing, the requirement is Node 18+ on macOS or Linux "and nothing else." Turf itself is downloaded at the first start, and its engine starts on demand.